Up to 48 hours can pass before a DNS change takes effect, and that delay can hold up the launch of a Linked billing app (Claude Platform OAuth, beta). When you publish, the Claude Console may require a TXT record in your DNS as proof that the app's domain is under your control. You don't have to wait for submission to see the record. The checklist on the app's page includes a step for setting the homepage and getting the record early, named **Prove your domain**.